**Q: We just set up OpenTelemetry export from Claude Desktop to our own collector. Does the firewall need a change?**

Yes. Once OpenTelemetry export is configured in Claude Desktop on third-party (3P), the perimeter firewall has to allow the host of the URL you set in `otlpEndpoint`.

Check the port and scheme, since this is a URL that you configure and not a fixed Anthropic host. The URL can name a port other than 443, and `otlpEndpoint` can use plain `http://`. The allowlist that you export from the **Egress** section of the in-app configuration window shows such an entry in the form `host:port`.